A customer sees nothing from the quoting chain until a person releases it, and the generated CAD model is never shown to a customer in any case. Four estimator sign-offs enforce this: sending the questions (Gate 1, step 4), confirming the bid/no-bid (Gate 2, step 5), confirming the design so that hours rest on confirmed work (Gate 3, step 8), and releasing the quote (Gate 4, step 11). Gate 1 also ensures no mail is sent on anyone's behalf. Together they are the approval gates of `rfq-to-quote`, a skill in Anthropic's Claude for Manufacturing plugin.